Keeping the same credential after a Claude Compliance API authentication failure is possible if it was just disabled, because a disabled key can be switched back on. Deletion rules that out, as a deleted key cannot be restored. Expiry also calls for a new key. So does a stored secret that turns out to be wrong, given that the full value is displayed a single time at creation. All of these situations reach the client as HTTP 401 with the type `authentication_error`.